The ad-manager skill in Anthropic's Small Business plugin has a diagnostics reference that sets the minimum data needed before an advertising decision. Pausing a campaign needs 30 days or 50 results, whichever comes first. Declaring a creative (one version of an ad) a winner needs 1,000 impressions and 15 results per variant. Calling a cost-per-result trend real needs 3 consecutive weeks in the same direction. A result is the outcome a campaign is measured on, such as a lead.